Years of client records sit in the customer database of a small staffing agency, and its founder is nervous about loading a batch of new prospects into it unseen.

The lead-finder skill in Anthropic's Small Business plugin addresses that moment. Its output template tells Claude to write to the CRM (the customer database) only after an explicit yes, and only after saying exactly what will happen. The template's example uses HubSpot:

```
Ready to add to HubSpot: 47 companies and 39 contacts, tagged
"prospect-list-2026-07". Nothing existing gets modified. Say go and I'll create them.
```

The message states how many companies and contacts will be added, names the tag, and confirms that nothing existing is touched. The template gives its reason: a bad bulk import takes hours to unwind, and the owner has no way to preview it themselves.